**Q: I've locked in both my organism and my method. As I understand it, the bio-research plugin's parameter skill still counts two fixed choices as acceptable. Right?**

Yes, by count alone. The diagnostic summary in the Parameter Fixation Strategy skill, part of Anthropic's bio-research plugin, rates a project by how many parameters are fixed, meaning choices that must stay. More than 2 is Too Many, 1–2 is Just Right, and 0 is Too Few (too broad). The summary also has you record your primary fixed parameter, the one that matters most, and the reason for fixing it, such as expertise, passion or resources. Two fixed choices can still be a problem, though: the skill's GLP-1 T cell example fixes two and is labeled over-constrained.